**Approvals in Claude's connected tools and scheduled tasks**

Approvals determine whether Claude checks with the user before taking an action in a connected tool, for example changing a record. Whether it asks depends on the user's permission setting. Scheduled tasks are a separate case: they have their own approval mode, and a newly created task may be set to act without asking. After creating a scheduled task, open it and check which mode it is in.